If thinking blocks from Claude Sonnet 5.5 arrive with a signature but no text, the request is running with the default display setting for extended thinking. Empty text does not make the reasoning free, since the thinking tokens are billed all the same. The setting responsible is `display` in the `thinking` parameter, whose default on Claude Sonnet 5.5 is `"omitted"`. Code that prints the reasoning needs the value `"summarized"`, as in `thinking={"type": "adaptive", "display": "summarized"}`.